**Natural-language requests in the Confidence plugin**

The Confidence plugin for Claude Code lets users ask Claude to work with their Spotify Confidence feature flags in natural language. Its marketplace listing gives three example requests: "create a feature flag for the new checkout flow", "list all active flags" and "resolve flag values for user segment X". The examples correspond to three of the plugin's flag operations, namely create, list and resolve.